**We paste strangers' ticket text into the `user.define_outcome` description instead of a chat message. That keeps it from swaying tool permissions, right?**

It doesn't. In Claude Managed Agents, the `auto` permission policy's server-side evaluation reads both `user.message` events and the description of a `user.define_outcome` event as the developer's intent. Untrusted end-user input relayed in either one is read as your intent too, and it can get a tool call allowed.

The fix is in the policy. Put `always_ask`, which holds a call until you send `user.tool_confirmation`, on every tool that you would not let that ticket author run without review. This `configs` entry does so for `bash`:

```json
{ "name": "bash", "permission_policy": { "type": "always_ask" } }
```